**Q: Steps to get Claude running in a FedRAMP High or IL2 environment on Google Cloud?**

Anthropic gave three steps in its April 2, 2025 announcement about Claude on Google Cloud's Vertex AI:

1. Set up a Google Cloud environment with Assured Workloads configured for FedRAMP High or DoD Impact Level 2 (IL2). Assured Workloads provides enhanced security and compliance controls designed for government workloads.
2. Access Claude models through the Vertex AI Model Garden.
3. Begin building with Claude using the Vertex AI API endpoints.

Because Claude on Vertex AI is fully managed and serverless, the agency has no infrastructure to provision or manage. Anthropic also invited customers to contact its team for guidance on integrating Claude into federal client applications in compliance with FedRAMP and DoD security requirements.